An administrator assigns a custom role with Security posture access to a group in claude.ai, yet one person in that group still cannot see the page headed **Security Center**. One thing to check is the Members page. Someone listed there as **User** or **Admin** gains nothing on this page from custom roles, because those roles grant Security posture access only to members whose role type is **Custom**.